One shared HTTP client sends every Claude API call for a comic-book lettering app. Some calls are meant to be charged to the studios that use the app, and the rest are the developer's own test traffic. She is deciding whether to attach a beta header to everything or only to part of it.

Charging a customer's Claude organization for requests is linked billing, a beta feature on the Claude API. Its beta header value is `user-profiles-billing-2026-10-01`, and the rule turns on a single parameter: a request needs the header only when it sends `billing_policy`. Her client can check each outgoing request for `billing_policy`, add the header when the parameter is present, and leave it off otherwise. Test calls without `billing_policy` need no change. Since this is a beta, parameters and behavior can still change.